Business Context is a part of Anthropic's warehouse skill skeleton (June 3, 2026) that covers entities and terminology. Under entity disambiguation, marked "MUST CLARIFY", it notes terms that can mean more than one entity and records which "users" identifier gives accurate counts and which ones inflate them. For deprecated product names that still appear as frozen values in the data layer, Claude is to "write with the new names, filter with the old". For unfamiliar terms, it is to search internal docs and not guess.